# Review conversation: tools, credentials and approvals in a third-party Claude Desktop deployment

Two administrators went through the third-party (3P) changes in Claude Desktop v7.37095.0 (2026-11-24).

**Priya:** Developers say connectors now appear in their WSL Code sessions. Do we need a separate policy inside the distribution?

**Tom:** The release added connectors, people's own MCP servers and some of the app's tools to those sessions, but they run on Windows, not in the WSL distribution. The MCP settings and tool policy are the ones a local session uses.

**Priya:** We use Bedrock with a named AWS profile. What travels to an SSH host?

**Tom:** The laptop's AWS credentials are not sent. For Code sessions over SSH to Linux and macOS hosts, which this release added for that setup, Claude Code signs in with the host's own profile of the same name. We limit which hosts people can open with `sshHostAllowlist`.

**Priya:** And live artifacts that call MCP tools?

**Tom:** With `mcpPersistentAlwaysAllowEnabled` at `false`, they ask for approval on each call. The prompt is skipped only when we provide the server, in `managedMcpServers` or an organization plugin, and set the tool to `allow`.

**Priya:** Last one. Cowork tasks were supposed to gain messages from Claude partway through.

**Tom:** They did, on supported models. In v7.37095.0, though, Claude didn't send them where `otlpContentCapture` included `userPrompts`, `assistantResponses` or `toolDetails`. A later release changed that, so Claude can send them with those values listed.